**Two log lines: `cannot create the memory store's folder` and `the worker host must make this mount path writable`. Is my API key missing a permission?**

The problem is a filesystem permission on the host. These messages from a self-hosted Managed Agents worker (beta) mean that the operating system user the worker runs as cannot create directories under `/mnt/memory`. Create that directory and `chown` it to the user. With `workeruser` standing in for your worker's account, run these from an account that has the rights to do so:

```bash
mkdir -p /mnt/memory
chown workeruser /mnt/memory
```

macOS is the exception. It has its own host preparation steps, which you follow in place of these commands.